`sendChatbotMessage(toJid, accountId, content)` delivers messages in the chatbot example of the Zoom plugin, a partner-built Claude plugin in anthropics/knowledge-work-plugins. It POSTs JSON to Zoom with a Bearer access token. In the body, `robot_jid` is the bot's JID (its address-style identifier), `to_jid` is the recipient, and `account_id` and `content` complete the request.

```javascript
const body = {
  robot_jid: process.env.ZOOM_BOT_JID,
  to_jid: toJid,
  account_id: accountId,
  content: content
};

const response = await fetch('https://api.zoom.us/v2/im/chat/messages', {
  method: 'POST',
  headers: {
    'Authorization': `Bearer ${accessToken}`,
    'Content-Type': 'application/json',
  },
  body: JSON.stringify(body),
});
```